**Claude API: which families can compact in the background**

On the Claude API, the Messages API lists 18 models for background compaction, the beta (header `compact-2026-09-04`) that summarizes a conversation while it carries on. No other platform lists as many.

| Family | Versions |
| --- | --- |
| Claude Fable | 5.2, 5.1, 5 |
| Claude Mythos | 5.2, 5.1, 5, Mythos Preview |
| Claude Opus | 5.6, 5.5, 5, 4.8, 4.7, 4.6 |
| Claude Sonnet | 5.6, 5.5, 5, 4.6 |
| Claude Haiku | 5.5 |